Plugin marketplaces can be provisioned per user from the bootstrap server in third-party (3P) Claude Desktop deployments, following the v1.19367.0 release of 2026-07-07. MDM-provisioned marketplaces are not cleared when the server's response leaves the setting out; they stay as they are. The setting, labeled beta in that release, is `allowedPluginMarketplaces`.